**`/write-spec` and the `feature-spec` skill**

`/write-spec` is a slash command in Anthropic's Product Management plugin. Given a problem statement or a feature idea, it writes a feature spec or a structured product requirements document (PRD). The result includes user stories, requirements prioritization, success metrics, and scope management. The plugin also has a skill on the same subject, `feature-spec`, which covers PRD structure, user stories, requirements categorization, and acceptance criteria.